An environment in Claude Managed Agents cannot be deleted while any session still references it. Once no session points to it, a Java application can remove it by passing its ID to `delete` on `client.beta().environments()`, a beta method of the Anthropic Java SDK. For an environment whose sessions should keep going, the SDK has a separate `archive` method, which makes the environment read-only and lets existing sessions continue.

```java
// only if no sessions reference it
client.beta().environments().delete(environment.id());
```